**Reading a long list of skill usage rows**

By default, a skill usage response from the Claude API holds up to 100 results. A Claude Enterprise organization calling `GET /v1/organizations/analytics/skills` with a `read:analytics` key can choose any page size between 1 and 1000 through the `limit` parameter. To continue past one page, the client takes the cursor in the response's `next_page` field, treats it as an opaque string, and sends it back as the `page` parameter.

```http
GET /v1/organizations/analytics/skills?date=2026-03-02&limit=1000
```